**Get Bundle Repositories (Claude Tag, beta Organization API)**

Get Bundle Repositories returns the GitHub repositories to which a Claude Tag Bundle grants Claude write access or read-only access. The repositories are given by their current names. The endpoint is part of Anthropic's beta Organization API.

```
GET /v1/organizations/claude_tag/bundles/{bundle_id}/repositories
```

Two kinds of access are excluded from the response: access to a personal account's repositories, and access that Claude's GitHub App cannot use now.